The health and metrics pages of the self-hosted runner's orchestrator got their own host option in Claude Code 2.1.334. People who operate a self-hosted runner for Claude Code, Anthropic's agentic coding tool, give this option to the orchestrator, and the release notes show it with the value 127.0.0.1. Written out in full, the flag is `--health-host 127.0.0.1`.